The HubSpot Owners API covers the users who can own CRM records. `GET /crm/v3/owners` lists them and accepts the parameters `email`, `limit`, `after` and `archived`. `GET /crm/v3/owners/{id}` returns one owner, and its `idProperty` parameter is either `id`, the default, or `userId`. The HubSpot plugin's API reference in `anthropics/claude-tag-plugins` notes that the owner `id`, not the `userId`, is the value to write into `hubspot_owner_id`.

```
GET /crm/v3/owners
GET /crm/v3/owners/{id}
```